**Q: Dispatch retired. Do my old chats get migrated for me?**

They don't. Chats from Dispatch, the limited beta feature associated with Claude Cowork that let you message Claude from your phone and have it work on your computer, move only if you choose to move them. If you make no such choice, your Dispatch chats aren't moved. Your Dispatch memory is treated the same way: it doesn't move unless you decide to move it.

How to keep your chats is explained in the Claude support article "What happened to Dispatch in Claude Cowork," which you can find at https://support.claude.com/en/articles/13947068.